A developer who wants a Claude agent to remember things between sessions can build on Anthropic's own Claude API, on AWS, or on Google Cloud. AWS accounts for two of the options, Amazon Bedrock and Claude Platform on AWS, while the Google option is Claude Models on Google Cloud (Anthropic managed). Across all four platforms, the capability is reached through the Managed Agents API, is in beta, and goes by the name memory stores.